**Why Claude Tag can quote a page it can't open**

A Slack thread may show Claude Tag quoting a web page even though it is unable to open that page directly. Two separate paths explain this. Opening the page is a network request, which needs a matching connection rule, domain entry or environment setting. The quoted text can arrive by another route, one that runs on Anthropic's servers and isn't subject to those layers. That route is web search. Claude Tag is the Team and Enterprise product that puts Claude in Slack channels.